**The MCP Inspector web client**

The web client is the graphical surface of the MCP (Model Context Protocol) Inspector and the richest one it offers. It has two parts: a single-page app that runs in the browser, and a small Node server behind it. The Node server, not the browser page, owns the actual MCP connections. Because the web client is the Inspector's default mode, it starts without any mode flag:

```bash
npx @modelcontextprotocol/inspector
```